A genetic counselor pulling diagnoses from notes does not want a line about the patient's mother having breast cancer counted as the patient's own disease. The clinical-note-extract skill in Anthropic's anthropics/healthcare GitHub repository handles this with three assertion axes: `presence` (present/absent/possible), `temporality` (current/historical/hypothetical) and `experiencer` (patient/family_member/other). These are assigned only when the schema marks the field `finding: true`, and they follow the rules in `references/assertion-classes.md`. Even then, Claude is told to set only the axes that the note moves off their default. For fields without `finding: true`, the axes are omitted. So the counselor needs to mark her diagnosis field `finding: true` in the schema if she wants the assertion axes, including who experienced the condition, recorded on the entry.